A freelance consultant is working through Anthropic's agent workshop on SEC filings alone at home, with no instructor to ask, and he would like something to lead him step by step. The Research Desk workshop, in the `research-desk/` directory of anthropics/cwc-workshops, bundles a coach for use in Claude Code.

He opens that directory in Claude Code, where the bundled `/workshop` skill is invoked with commands such as these:

```
/workshop act 1
/workshop next
```

Acts are the stages of the walkthrough in `WORKSHOP.md`, which fill in the numbered `TODO(workshop-N)` stubs left on the `main` branch. The skill either makes each change or guides him through making it, and it explains the change as it goes.